**Re-approval as a token refresh: works for one scope set only (Linked billing beta, Claude Platform)**

Re-approval means sending a customer to approve your app for a user profile that is already connected to their Claude organization. In Linked billing (beta), it can renew the access token, provided the connection has `billing:attribution` and nothing else. Approve that scope again and the code exchange gives back the existing connection ID plus a new access token, which you store. A connection scoped `billing:attribution offline_access` behaves otherwise: repeating those scopes yields `invalid_grant`.